Ingrid, an engineering manager, has three requests on her desk. One developer wants Claude Code to trust his personal test bucket, the whole company needs its source-control org trusted, and a nightly automation job needs an extra domain for that run only.

All three use the `autoMode` settings block, which tells the classifier in Claude Code's auto mode which repos, buckets, and domains are trusted. The classifier, which reviews tool calls in place of routine prompts, reads `autoMode` from three scopes:

- The developer's bucket goes in `~/.claude/settings.json`, the scope for one developer's personal trusted infrastructure.
- The company org goes in managed settings, which distribute trusted infrastructure to all developers.
- The nightly job passes inline JSON through the `--settings` flag or the Agent SDK, which gives per-invocation overrides for automation.

Entries from each scope are combined. Project settings files aren't read for `autoMode`.